Pixeltable, according to the listing for the Pixeltable plugin in the Claude marketplace, is a single unified system that takes the place of stitching together LangChain, pandas, and vector databases. The listing says that inserting a row into a Pixeltable table automatically triggers the entire computed-column pipeline. The plugin helps users build multimodal AI applications on this declarative table framework.